An IT contractor looks after the software of a dog grooming business and keeps an inventory of what each tool links to. The owner wants to manage the shop's GoHighLevel calendar from Claude, and the contractor needs to record which address the add-on reaches.

The add-on is Appointment Booking for GoHighLevel, a MakeBox plugin in the Claude marketplace. It includes one connector, named Makebox Ghl, which connects to `mcp.makebox.ai`. On the plugin's page this appears first under "What's included", ahead of the eight skills that handle tasks such as booking visits and showing the schedule.

The contractor's inventory entry therefore has three parts: the plugin is Appointment Booking for GoHighLevel, the connector is Makebox Ghl, and the address is `mcp.makebox.ai`.